Each mode of data-context-extractor, a skill in Anthropic's Data Analyst plugin (anthropics/knowledge-work-plugins), has its own trigger phrases. Bootstrap Mode, which creates a new company-specific data skill, responds to requests like "Create a data context skill", "Set up data analysis for our warehouse" or "Generate a data skill for [company]". Iteration Mode, which improves an existing skill, responds to "Add context about [domain]", "The skill needs more info about [topic]" or "Improve the [domain] reference".